A contractor at a client's office opens the list of cloud sessions in the Claude Code VS Code extension and gets an error instead. The client's network passes traffic through a proxy that inspects TLS connections.

The **Cloud** tab of the Claude Code VS Code extension can fail behind such a proxy until Claude Code trusts the proxy's certificate. The wording varies, so any of these messages can point to that cause:

- `Couldn’t load cloud sessions`
- `Cloud sessions could not be loaded`
- `Cloud sessions could not be read right now`
- `Your organization's policy could not be checked`
- `Remote server is not connected`, shown by earlier versions

He can run **Claude Code: Show Logs** and look for `an authority that Claude Code does not trust`. On extension version 2.1.307 or later, setting `NODE_EXTRA_CA_CERTS` to the proxy's root CA certificate establishes the trust.